**`tool_schema_changed` versus `tool_set_changed`**

These are the two patterns for tool-related breaks in the preserved-thinking prefix check, the Claude API test (run by Claude Fable 5.1, among other models) that nothing ahead of a replayed `thinking` block has changed.

- `tool_schema_changed`: an existing tool's description or schema was edited.
- `tool_set_changed`: a plain tool was added or removed.

The consequence does not depend on the pattern. In either case the thinking blocks produced before the change are invalidated.